**Q: I assumed that once I approve computer use in Claude Code, the approval lasts as long as I keep working. Why was I no longer approved after a break?**

Approvals expire. Claude Code 2.1.335 (December 3, 2026) changed computer use approvals to end on these timers:

- After 2 hours without computer use.
- After 30 minutes without computer use, for the clipboard and system shortcuts.
- Always 24 hours after you approve.

The first two count time without computer use, so a 45-minute gap ends a clipboard or system shortcut approval but stays under the general 2-hour limit. The 24-hour limit counts from the moment you approved and applies however active you have been, so steady use doesn't extend an approval past it.